A front-end developer is choosing which language her code-writing agent should produce for small web widgets. Plain JavaScript seems simpler, but she wants the agent to find its own mistakes. Anthropic's article "Building agents with the Claude Agent SDK" treats code linting, the automated checking of code against rules, as an excellent form of rules-based feedback. It also says the more in-depth the feedback, the better. From that, the article concludes it is usually better to generate TypeScript and lint it than to generate pure JavaScript, because TypeScript provides multiple additional layers of feedback. The word "usually" matters: Anthropic states this as a general preference, not an absolute. Following the advice, the developer would have her agent write the widgets in TypeScript, run the linter on them, and return the lint results to the agent.